**I assumed an advisor in Claude Managed Agents is just another subagent, so I was going to add it to `subagents.predefined_agents`. And I suppose I need a roster before I can have one?**

Both assumptions are wrong. The advisor, a model that the session's primary thread consults mid-turn for guidance, is never listed in `subagents.predefined_agents`, and it is never listed in `workflows.predefined_agents` either. It has its own member, `advisor`, in the agent's `multiagent` block: `{"type": "enabled", "model": "<model id>"}`.

A roster, the set of subagents a coordinator can delegate to, is also not a prerequisite. In Managed Agents (beta), a solo agent with no subagents can have an advisor, and so can a coordinator with a full roster.